**"Latest" is resolved once, when the list is sent**

Suppose a lead agent in Claude Managed Agents (beta) is created with a test-writing agent referenced by ID alone. The lead gets whichever version was newest at creation and keeps it, even after the test-writing agent changes. An update to the lead that sends the list resolves the newest version again, while an update without the list keeps the existing pin. This is how a `predefined_agents` entry without `version` behaves in the `multiagent_20261001` type, which Amazon Bedrock does not offer.